On Tuesday morning the help desk at a fintech company gets a dozen messages from developers asking why Claude Code wants them to approve something. The evening before, Lucía, the Claude apps gateway administrator, had moved telemetry to a new collector address.

The prompt is expected. Lucía changed `OTEL_EXPORTER_OTLP_ENDPOINT` in a managed policy's `env` block, the setting that makes sessions signed in through `/login` export telemetry directly to a collector instead of through the gateway relay. Whenever that endpoint is added to a policy or changed, Claude Code shows each developer the security approval dialog and applies the endpoint in an interactive session only after the developer approves it.

Before her next endpoint change, Lucía can tell developers that the dialog is coming. Direct export applies to machines running Claude Code v2.1.265 or later.